Some web apps need to join a real Zoom meeting and display it inside their own page layout, with custom placement and styling around the Zoom meeting UI, while keeping Zoom meeting semantics such as real join and start behavior. For those requirements, the Zoom plugin in Anthropic's anthropics/knowledge-work-plugins repository recommends, in its "Custom Meeting UI (Web)" guide, using Meeting SDK Component View.